A small team at a restaurant chain wrote an MCP server for adjusting menu prices. It has no login, because it has only ever lived on the private network. Now they want Claude to reach it, and they assume the private connection is protection enough.

An MCP tunnel in Claude Enterprise carries Claude's requests to that server, but the server needs its own sign-in. The team should require OAuth on each MCP server behind the tunnel, following the [MCP authorization specification](https://modelcontextprotocol.io/specification/2025-11-25/basic/authorization). They should also check whether OAuth sign-in has to be set up through the tunnel.

OAuth is the layer that blocks unauthorized use of MCP tools by traffic that has already reached the server. Such traffic is possible: the tunnel's proxy, which forwards requests to the servers, doesn't authenticate its caller, and the tunnel's TLS session doesn't prove that Anthropic sent a request.